If Anthropic has said that a platform's customers apply directly for Enterprise Frontier Safeguards (EFS), the platform has no use for the eligibility list or the matching script. It also doesn't follow the first three steps of the standard path, which are the eligibility check, creating and marking the user profile, and the wait for approval. In their place comes the path called "Onboard a customer who applies to Anthropic".